The lead processor plugin that Elli Rader built in Claude Cowork for Blank Metal took about 20 minutes on the first pass. At the time of her Q&A with Anthropic it was on its third version, with roughly an hour of total development time from the beginning. Rader, the firm's Chief Revenue Officer, said the day she built it was when she realized how much Claude could do without her needing to loop in engineering every time she had an idea.